A technical writer runs a small TypeScript Agent SDK agent that drafts release notes and saves them as `NOTES.md`. One morning she finds that yesterday's hand-edited copy has been replaced by a fresh draft.

That is how the built-in `Write` tool behaves. It writes a file to the local filesystem, and when a file already exists at that path, it overwrites it. The input type, `FileWriteInput`, has just two fields, both required strings: `file_path` for the destination and `content` for the text to be saved.

```typescript
type FileWriteInput = {
  file_path: string;
  content: string;
};
```

The type has no field for appending or for keeping the old version. To preserve her edits, she can tell the agent to save each draft under a new path. For changing only part of an existing file, the `Edit` tool does exact string replacements.